`sandbox.workspace.size` is the setting that changes the volume size each session keeps when self-hosted Claude Managed Agents runs on Kubernetes. Left unchanged, the volume is 10 GiB. This matters for scheduled deployments, which start a new session for each timed run, because the server doesn't archive the sessions of finished runs. With 10 GiB volumes, an hourly schedule accumulates 240 GiB per day until you free the sessions' volumes.